Analytics Chat, where Enterprise plan users ask Claude about their organization's usage, returns answers in two parts. One part presents the data in one of three forms: a chart, a table, or a stat card. The other is a short written summary that comes with it. A question about seats, for example, gets one of those displays together with a brief summary.